Warehouse planners at a beverage distributor report a dead end. When they try to link Claude to the stock forecasting tool, the browser jumps to an address that never loads, so no login form appears.

The tool is reached through an MCP tunnel in Claude Enterprise, and the connector's sign-in is redirecting to a tunnel address. Sign-in takes place in each member's browser, so the fix is to give those browsers a sign-in URL that they can reach.

The developer chooses how Claude finds the OAuth endpoints and uses that method. If the method is a Tunnel OAuth configuration, the **Authorization endpoint** field is set to the reachable sign-in URL.

For a research preview tunnel, whose page in claude.ai shows a **Beta** badge or **Beta token** or has no **Connect tokens** section, this fix applies only on release 3.0.0 or later.